**Q: I've written bash validators for years. What would I gain by letting a prompt do the checking in a Claude Code hook?**

A: The hook-development skill in the plugin-dev toolkit credits prompt-based hooks, the kind declared with `"type": "prompt"` and evaluated by an LLM, with four benefits. Decisions are context-aware because they rest on natural language reasoning. The evaluation logic is flexible and needs no bash scripting. Edge cases are handled better. The hooks are also easier to maintain and extend. These are the benefits that the skill lists for the hook type it recommends. Bash keeps a place in its guidance: command hooks, which execute bash commands, are what it names for fast deterministic validations, file system operations, external tool integrations and performance-critical checks.